**Why an independent Claude search evaluation may score low**

An outside team runs Claude on DeepSearchQA or BrowseComp and gets a number below the published one. One thing to inspect is how the requests were set up. Agentic search tasks can involve 30+ tool calls and hundreds of thousands of tokens, and at that scale a few Messages API parameters that are irrelevant to brief chats start to carry the result. This is harness configuration, the settings of the loop that wraps the model, and a June 25, 2026 Claude Cookbook notebook identifies it as a common cause of such gaps.